**Command availability in Claude Code**

Command availability in Claude Code varies from user to user. Three things determine which commands appear: your platform, your plan and your environment. `/upgrade` is one example, as it does not show on Enterprise plans. Typing `/` in a session displays the commands available to you, apart from a few that stay hidden from the menu until their full name is typed.